Operators of a log-investigation console stare at a spinner while Claude works, and they want to see the shell command as soon as it is composed. Streaming on the Claude API provides this. With `"stream": true`, events from the code execution tool arrive as they happen.

First, a `content_block_start` event opens a `server_tool_use` block that names the sub-tool, here `bash_code_execution`. The input follows in `content_block_delta` events whose delta type is `input_json_delta`, with the text in `partial_json`:

```sse
event: content_block_start
data: {"type": "content_block_start", "index": 1, "content_block": {"type": "server_tool_use", "id": "srvtoolu_xyz789", "name": "bash_code_execution"}}

event: content_block_delta
data: {"type": "content_block_delta", "index": 1, "delta": {"type": "input_json_delta", "partial_json": "{\"command\": \"python analyze.py\"}"}}
```

The console can show a "running" row on the start event and fill in the command from the `partial_json` values at the same `index`. The input streams as partial JSON, so a single delta shouldn't be assumed to parse alone.